A Zoom Rivet app sometimes has to answer chatbot commands and also look up data through the Team Chat API, for instance a bot that lists a user's channels when asked. The Zoom plugin for Claude, a partner-built plugin in Anthropic's knowledge-work-plugins repository, covers this case in its rivet-sdk skill. There, the example for running both jobs in a single app is titled Multi-Client Pattern (Two Modules, Two Ports).